User notice is part of Anthropic's policy on government requests: when a government requests a user's data, Anthropic notifies that user. Notice is withheld when Anthropic believes it is legally prohibited from giving it, and also when other rare exceptions apply. Those rare exceptions include situations where a child is at risk of harm and cases of emergency.